**Q: Is mid-chat `role: "system"` an Opus-only thing? That's what I remember hearing.**

It reaches well beyond Opus. A mid-conversation system message is an operator instruction appended to `messages[]` in the Claude API after a chat has begun. By family, these models accept it, with no beta header:

- **Opus:** Claude Opus 4.8, 5, 5.5 and 5.6
- **Fable:** Claude Fable 5, 5.1 and 5.2
- **Mythos:** Claude Mythos 5, 5.1 and 5.2
- **Sonnet:** Claude Sonnet 5.5 and 5.6
- **Haiku:** Claude Haiku 5.5

Claude Sonnet 5 is excluded; use the top-level `system` field there. Being on this list is not sufficient by itself, because availability also depends on the platform through which you call the model. Check both before sending one.